**Denying prompts for one Claude Code run or across sessions**

To refuse approval-needing calls in only one non-interactive Claude Code run, add `--permission-prompts none` alongside `-p`. When the same behavior should hold more widely, use a setting. It reaches agent teams, subagents, Desktop app sessions (both local and SSH), the VS Code extension, interactive terminal sessions, and `-p` runs. That setting is `permissions.denyInsteadOfPrompting`, which needs Claude Code v2.1.319 or later.